Test scores for a Claude-powered birdwatching identification helper have stayed inside the noise band for three rounds, although each prompt edit looked sound. The developer is about to try a fourth edit.

Claude Platform's eval hill-climbing workflow treats two or three such rounds as a stall and spends the next round sorting every remaining train-split failure by root cause: artifact gap, grader disagreement, harness or infrastructure, structural, or variance. This sorting exposes two patterns that the per-round analyzer, the step that reads failures and picks the next change, cannot surface.

One is the long tail: many small failure buckets costing one or two cases each. The other is mid-run grader drift, in which a rubric is subtly wrong for one feature or a canonical answer has gone stale. A breadth pass addresses the first, and re-reading the rubric addresses the second.